**`analytics().cost()` in the Anthropic Rust SDK**

`client.beta().organization().analytics().cost()` is a beta resource in the Anthropic Rust SDK (anthropic-sdk-rust) for reading an organization's cost analytics. Its single method, `list`, takes a `CostListParams` value and sends `GET /v1/organizations/analytics/cost`. Once the call is awaited, the return type is `Page<BetaAnalyticsCostItem>`, which is a page of cost items.

```rust
// params: CostListParams
let costs = client
    .beta()
    .organization()
    .analytics()
    .cost()
    .list(params)
    .await; // Page<BetaAnalyticsCostItem>
```